**Reminding people to import without another email**

Three reminder emails in, Tomás still gets help-desk tickets from sales reps who can't find where to bring over their claude.ai chats. His company has moved from Claude Enterprise to Claude Desktop on 3P, the version of the desktop app that uses the company's own cloud provider for inference.

The optional import prompt fits this problem. It prompts users to import when they start a new chat or task, so they don't have to find the setting themselves. Tomás controls it with `bannerBehavior` under `claudeAiImport`, which accepts `off`, `detect`, or `show`. The default is `off`, which is why his reps haven't been prompted. Importing Claude Enterprise history still requires the import wizard to be enabled and member data export to be on in claude.ai.